**Worked example: labelling thinking and answer in a Python stream from Claude Opus 5.6**

Suppose a command-line tool built on the Claude API Python SDK should print a heading for Claude's thinking and another for its answer. A streamed response is made of content blocks, which can be text, thinking or tool use, and each kind is handled separately. The tool loops over the stream object directly and inspects each event's `type`:

```python
with client.messages.stream(
    model="claude-opus-5-6",
    max_tokens=64000,
    thinking={"type": "adaptive", "display": "summarized"},
    messages=[{"role": "user", "content": "Analyze this problem"}]
) as stream:
    for event in stream:
        if event.type == "content_block_start":
            if event.content_block.type == "thinking":
                print("\n[Thinking...]")
            elif event.content_block.type == "text":
                print("\n[Response:]")

        elif event.type == "content_block_delta":
            if event.delta.type == "thinking_delta":
                print(event.delta.thinking, end="", flush=True)
            elif event.delta.type == "text_delta":
                print(event.delta.text, end="", flush=True)
```

A `content_block_start` event announces that a block is opening. Its `event.content_block.type` says which kind, so it is the place to print a heading.

A `content_block_delta` event brings an increment of content. The field to read depends on the delta's type: `thinking_delta` puts it in `event.delta.thinking`, and `text_delta` puts it in `event.delta.text`.

The `"display": "summarized"` entry is what gives the thinking branch something to print. Fable 5/5.1/5.2, Mythos 5/5.1/5.2, Opus 4.7 and later, and Sonnet 5 and later default to omitted display, which leaves the thinking text empty.

Timing also matters for this tool's output. On Claude Opus 5.6, as on Claude Sonnet 5.6, a summary arrives only when its thinking block finishes, so it does not show up while that block is still in progress.